**Company-wide guidance and project guidance in one session**

Marcus, a consultant building agents for a retailer, already attaches a company writing guide to each agent. He now wants to mount a project repository that has its own test conventions, and he fears he has to choose one or copy everything into one place.

Claude Managed Agents (beta `managed-agents-2026-04-01`) supports both together. Skills API skills are uploaded and attached to the agent with `skills=[{"type": "custom", "skill_id": ...}]`. Repository skills live at `.claude/skills/<name>/SKILL.md` and are discovered at session start when a session mounts the GitHub repository, with no upload and no `skills` entry. The two mechanisms coexist on one session, and both kinds appear in the agent's list of skills.

Marcus leaves the writing guide on the agent and adds a `github_repository` resource to the session, running on an Anthropic-hosted `anthropic_cloud` environment, which repository discovery requires.